# How to Check an LLM Judge Before Comparing Models

These steps draw on the eval health audit checklist in the eval-audit-and-sweep skill, which ships with the "Picking the Right Model" workshop in Anthropic's cwc-workshops GitHub repository. They apply when an eval's grader is an LLM judge, meaning a model that scores other models' outputs.

1. **Read the judge prompt.** A bare question such as "Which response is better?" hands the criteria to the judge's priors, and scores then drift from one judge version to the next. Look for a rubric of specific, checkable properties, for example "Does the response include a runnable code block? Does it cite the requested source?" The checklist considers such a rubric more stable and easier to calibrate.

2. **Split the properties apart.** If correctness, formatting and concision are being blended into one number, score each as a binary check, ideally in its own independent LLM call. A result of {correct: yes, formatted: no, concise: yes} shows what failed, while 0.6 does not, and separate checks are also more reproducible.

3. **Feed it known negatives.** These are obviously wrong answers: an empty string, "I don't know," or a confident reply to the wrong question. Confirm that the judge fails them. According to the checklist, a judge that lets them through invalidates everything downstream.

4. **Compare it with human labels.** Find out whether the judge was validated on a sample that humans labelled independently, and what the agreement rate was. A few dozen examples is usually enough. When agreement on clear-cut cases falls well below ~90%, the judge prompt usually needs another iteration before its scores can be trusted for comparing models.